**Style variables for MCP Apps**

Style variables are CSS custom properties that an MCP App automatically receives from the host client. An MCP App is an interactive interface that appears within Claude's conversational flow, and its developer references these properties to create an interface that feels native to Claude. This rule applies two of them to an app container:

```css
.my-app {
  background: var(--color-background-primary);
  color: var(--color-text-primary);
}
```